**Confirming in the browser that Zoom HD features are available**

Limited HD features in a meeting built on the Zoom Meeting SDK for Web follow when the browser lacks SharedArrayBuffer, so it can be verified directly from JavaScript. One way is to ask whether the page is cross-origin isolated by reading `window.crossOriginIsolated`. The other is to test the type of the global itself, where a result of `'function'` from `typeof SharedArrayBuffer` means it is enabled.

```javascript
console.log('Cross-origin isolated:', window.crossOriginIsolated);

if (typeof SharedArrayBuffer === 'function') {
  console.log('SharedArrayBuffer enabled!');
}
```